**My current rubric just says "make it a good report." How would an expert tighten that for a Claude Managed Agents outcome?**

Replace it with a list of concrete criteria, because the harness grades each iteration of a `user.define_outcome` job against the rubric. A starter for a competitor-pricing report covers file location, sourcing, structure, freshness and completeness, in that order below:

```python
STARTER_RUBRIC = """# Report rubric - starter, tune the criteria
- Output is a single `report.md` in /mnt/session/outputs/
- Every claim cites a source URL
- Includes a summary table with one row per competitor
- Prices are current as of the run date and each row says where it was read from
- No placeholder text, TODOs, or empty sections remain
"""
```

Tune these lines to your own deliverable, then pass the string from Python as `"rubric": {"type": "text", "content": STARTER_RUBRIC}`.